The CodeRabbit plugin for Claude Code, according to its Claude marketplace listing, provides external validation of code. It does this with a specialized AI architecture together with 40+ integrated static analyzers, which are tools that examine code without running it. The listing says that this combination offers a different perspective and catches four kinds of problems: bugs, security vulnerabilities, logic errors and edge cases.